When antitrust law says one thing and the Model Context Protocol project's antitrust rules say another, the law wins: it preempts and controls. The project's rules are also not intended to add obligations on top of what the law itself demands. This ordering is written into the MCP Antitrust Policy, a conservative document whose aim is to encourage compliance with the antitrust laws.